Once payroll has been posted to the books, the owner should receive a plain confirmation in three parts. The first gives the wages, employer taxes and cash posted. The second shows the amount allocated to jobs beside the amount left unallocated. The third states whether the entry balances and agrees with the debit made by the payroll provider. A mismatch in any part "gets said out loud, not smoothed over," in the words of payroll-prep, the skill in Anthropic's small-business plugin that sets this reporting format for Claude.